An administrator is setting up the email-agent demo from the anthropics/claude-agent-sdk-demos repository on a test machine. She wants to add the column for mail server identifiers to the email table, and she would rather not write any code to do it.

The manual option fits: the demo's migrations are SQL files, and the SQLite CLI can execute them directly. The migration she needs is `add-imap-uid.sql`, which adds an `imap_uid` column to the `emails` table for storing IMAP server UIDs. A single command applies it:

```bash
sqlite3 database/emails.db < database/migrations/add-imap-uid.sql
```

Here `database/emails.db` is the demo's SQLite database, and the `<` redirect feeds the migration file into `sqlite3`. Emails already in the table will have `NULL` for `imap_uid`, while emails synced afterward get their UIDs.